`ask` is the evaluated permission of a Claude Managed Agents tool call that has paused for the client's decision. A reconnect leaves that duty in place. The client answers paused calls on the live stream just as the normal streaming loop does, and it also answers any `ask` in the listed history that has neither a confirmation nor a result. In the Anthropic Java SDK's beta API, the answer is a tool confirmation event that carries the call's ID (`toolUseId` here) and `ALLOW` or `DENY`.

```java
client.beta().sessions().events().send(session.id(), EventSendParams.builder()
    .addEvent(BetaManagedAgentsUserToolConfirmationEventParams.builder()
        .toolUseId(toolUseId)
        .result(BetaManagedAgentsUserToolConfirmationEventParams.Result.ALLOW)
        .build())
    .build());
```